**`IBOAdmin`: the Admin role for Zoom breakout rooms**

`IBOAdmin` is the interface behind the Admin role in the Zoom Windows Meeting SDK's breakout room system. The partner-built Zoom plugin's guide, published in Anthropic's knowledge-work-plugins repository, gives it four capabilities: managing running breakout rooms, receiving help requests, assigning users and broadcasting. Admin is one of five breakout room roles, and the guide lists it in the typical role set of both the host and a co-host.